**Q: How do I measure latency changes that don't show up in a single Claude API request, like traffic-level tweaks or a cap on long-running work?**

These two cases have their own cheap routes. When a change acts on the shape of your traffic, go to your logs, because that is where its effect is visible. When the change is a limit, count on runs you have already recorded. That count matters because a stop that fires costs you an answer. Both follow the same principle that applies to all Claude API latency testing, which is to use the least expensive route that can actually see the change: logs for traffic shape, and a count over recorded runs for a limit.